**I'm new to this. How should I handle credentials for jobs that read or update our Claude IP allowlist?**

Start by storing fewer keys. In a Claude Console organization, an automated job whose platform has an identity provider can use a short-lived token through WIF in place of a stored key.

For keys that you do keep for the Claude Admin API's IP allowlist endpoints (beta, header `admin-ip-allowlist-2026-10-22`), limit who holds them. Put each one in a secrets manager, and delete it once it is out of use. That cleanup covers Console Admin API keys created before you started using this API.

In Claude Enterprise, match the scope to the job. A tool that only reads the list should get `read:ip_allowlist`, since `write:ip_allowlist` also lets it replace the list.